**Q: A teammate says `computer_20251124` works fine with Claude Fable 5.2, but I get a 400. Which of us is wrong?**

Possibly neither of you. Amazon Bedrock is the one platform where Claude Fable 5.2 and Claude Mythos 5.2 don't return that error. Everywhere else, including the Claude API, both models answer a request declaring the earlier `computer_20251124` computer use tool with a 400 error. Your teammate may be on Bedrock, or may be remembering Claude Opus 5, which accepts the tool when its beta header is sent.

On your platform, declare the computer use toolset, `computer_toolset_20260801`, in place of the old tool. Swapping the name isn't the whole job: your agent loop also has to be updated to work with the toolset.